Maintainers of an open-source charting library vote on their agent's proposed actions with two chat buttons. The bot behind the buttons is written in Python and has to turn each click into something the agent understands.

With Claude Managed Agents (beta), both buttons call `client.beta.sessions.events.send` in the Python SDK, passing the session ID and a `user.tool_confirmation` event. The `tool_use_id` is the ID of a tool-use event whose `evaluated_permission` is `"ask"`, meaning that the call waits for approval.

```python
# Approve button
client.beta.sessions.events.send(
    session_id,
    events=[{
        "type": "user.tool_confirmation",
        "tool_use_id": "sevt_011CZkZbMpR8aS3Wtv5Yq2Ln",
        "result": "allow",
    }],
)

# Reject button
client.beta.sessions.events.send(
    session_id,
    events=[{
        "type": "user.tool_confirmation",
        "tool_use_id": "sevt_011CZkZcNqT9bT4Xuw6Zr3Mo",
        "result": "deny",
        "deny_message": "Do not create issues in the production project. Use the staging project.",
    }],
)
```

The agent reads the `deny_message` in the tool result for the rejected call, so the text can point it to an alternative.